Leaving a tool call unanswered is not the way to skip it in the Claude API. If `write_file` fails and the application therefore declines to run the next call from the same turn, that next call still receives a result that briefly says why nothing ran:

```json
{"type": "tool_result", "tool_use_id": "toolu_02", "is_error": true, "content": "Not executed: the preceding write_file call failed."}
```

The block is a `tool_result` flagged with `is_error: true`. For skipped calls of the browser use tool or computer use tool, the wording is fixed by the tool itself.